"Which of these values does Claude actually need?" asks a developer at a ferry operator, looking at the onboarding sheet for a crew scheduling service that accepts signed tokens.

In the Claude Tag API (beta, Claude Enterprise organizations only), the matching credential type is `oauth2_jwt_bearer`, where Claude Tag signs a JSON Web Token (JWT) and swaps it for an access token. Its `auth` object has four required fields besides `type`:

- `private_key`: the secret, an RSA private key in PEM format, unencrypted.
- `token_endpoint`: the HTTPS URL for the exchange, with no IP address, username, query, or fragment.
- `issuer`: the `iss` claim.
- `audience`: the `aud` claim.

Three more are optional. `subject` sets the `sub` claim, `scope` sets the `scope` claim, and `jwt_lifetime_seconds` is an integer for how long the JWT stays valid, 300 by default. A login URL ending in `?tenant=ferries` can't be used, since it has a query.